**Two meanings of "still going" in a playlist importer**

A music app's agent on Claude Managed Agents imports playlists from several services while continuing to chat. Teammates keep disagreeing about whether an import is "done", because some mean a single tool request and others mean the code that launched it.

Async tools (beta, select models, header `managed-agents-2026-04-01`) define both. In these sessions the agent writes short scripts that call its tools, and Anthropic's servers run them.

- A **call** is open until it has a result.
- A **script** is open until the server ends it, or until its code has completed and none of its calls is open.

Take a script whose code has completed while one import call still lacks a result. That script remains open. It stops being open when the last call has its result, or earlier if the server ends it.